With a data retention exemption from Anthropic, an organization keeps working under Legacy zero data retention (Legacy ZDR) while it uses supported Covered Models, the Claude models that otherwise require data retention. The exemption, covered by the Enterprise Frontier Safeguards (beta) application, depends on Legacy ZDR being in place already and never switches it on. Its reach is narrow: an organization qualifies only when it is for internal use and HIPAA readiness is not turned on for it.